**Asking Claude what it picked up from an import**

After bringing memories over from another AI service, a user can hear from Claude directly about what it took in. A fresh conversation opens with the message "I updated my memory. What did you learn about me?" when the user clicks the button labeled "See what Claude learned about you." The button is part of Claude's experimental memory import on the web and Claude Desktop, in both the new and legacy memory experiences.